During design review, a biophysicist looks for energy calculations and an estimate of whether the candidates will clump, and finds neither among the results. The panel came from Binder Gauntlet, the skill in anthropics/life-sciences that designs de novo miniprotein binders and writes a validation dossier of the checks behind them.

According to its guide, physics-based and licence-gated checks are absent until the user supplies them. Rosetta or FoldX energies, and dedicated aggregation, solubility and T-cell-epitope predictors, stay under "not checked" in the dossier, the list of what was not assessed. To include them, he adds the tools to his image and to `TOOLS.md`, the file that tells Claude how to call each tool on the machine. The skill then uses them. The guide also asks teams to read the "not checked" list against their own diligence list before ordering or expressing a design.